**Resubmitting an old Claude Code prompt that had a large paste**

Recall a prompt from Claude Code's command history, even one from an earlier session, and resubmitting it sends the complete text behind its `[Pasted text #N]` placeholder once more. This lasts only as long as the stored copy does: the retention sweep rules delete cache files older than `cleanupPeriodDays`, after which the prompt may reference a paste that is gone. The stored copies that make recall work live under `~/.claude/paste-cache/`.